**My `S3Upload` tool class becomes `s3_upload`, right?**

*I'm matching on tool names with the Anthropic Java SDK and have classes with digits and acronyms.*

It becomes `s3upload`, with no underscore. When the SDK names a tool class registered through the beta `addTool()` method, it lowercases everything and inspects the neighbors of each uppercase letter. An underscore is inserted in just two situations:

- The uppercase letter comes after a lowercase one, which turns `ParseJSON` into `parse_json`.
- It sits between an uppercase letter and a lowercase one, which turns `MyJSONParser` into `my_json_parser`.

Every other position gets no underscore. The `U` in `S3Upload` follows a digit, so neither rule applies. To get `s3_upload`, set that name with `@JsonTypeName` on the class.